"Confirm Lifecycle Order", step 3 of the Meeting SDK Web runbook in the Zoom plugin for Claude, gives four stages for a Zoom Meeting SDK Web app:

1. Initialize the SDK and register event handlers.
2. Authenticate the SDK session/token.
3. Join or start the meeting or webinar with role-appropriate credentials.
4. Handle in-meeting events and network/media state updates.

The check is that an integration follows these stages in this order.